**We rotate client certificates regularly, and I've been telling my team to restart Claude Code each time. Is that still needed?**

For API requests, usually not on v2.1.232 or later. Write the new mutual TLS (mTLS) certificate and key to the same paths that `CLAUDE_CODE_CLIENT_CERT` and `CLAUDE_CODE_CLIENT_KEY` already point to. When an API request fails with a connection-level error, such as a connection reset or a TLS handshake error, Claude Code re-reads both files and retries with the new pair.

Before v2.1.232, Claude Code didn't re-read on connection errors and held the loaded pair until it next applied settings or was restarted. A restart is still needed if requests keep failing with an HTTP error after the swap, or to get the new certificate to OTLP telemetry exporters.